A developer building a fitness coaching app improved the agent that writes weekly training recaps. Monday's recaps arrived on time and read exactly like the old ones, as if the edit never happened.

The recaps come from a scheduled deployment in Claude Managed Agents (beta), which starts agent sessions on a cron schedule. A deployment runs one version of its agent and holds on to that version even when the agent changes. Each deployment run record shows the version it used:

```json
"agent": { "type": "agent", "id": "agent_01ghi789", "version": 3 }
```

To adopt the edit, the developer updates the deployment and passes the same agent ID again in `agent`. That moves the deployment to the agent's latest version. In the C# and Go SDKs the field is named `Agent`. No new agent ID is involved.